A URL ending in `/anthropic` is what you get when you query a Foundry backend for its destination in the Claude API Java SDK release for API version `2026-10-21`. If you configured a base URL, that is the one reported. Otherwise it is the URL the SDK built from the resource. This is the URL requests go to, and since `getBaseUrl()` was removed from the class, you read it with `FoundryBackend.baseUrl()`:

```java
backend.baseUrl();
```